**The "Share cloud sessions" admin setting in Claude Code on the web**

"Share cloud sessions" is an admin setting for Claude Code on the web that changed location in Claude Code 2.1.273 (September 15, 2026). It had been on the Claude Code page and was moved under Data and privacy. In its new place, Data and privacy admins could also manage it.